A managed IT provider colors tiles on a customer portal according to each security control's result. The developer wrote a long switch over every reason string seen so far, and worries that a new string will crash it.

The security posture endpoint of the Claude Compliance API (`GET /v1/compliance/organizations/{organization_id}/security_posture`) gives each control two related fields. `status` is the reason for the result, and `rating` is the result itself. Every status has exactly one rating: `passed`, `failed`, `not_attested` or `descriptive`. More values can be added, so a control with an unfamiliar `status` is counted by its `rating`, and an unfamiliar `rating` is read as not Passed.

```python
def is_passed(control):
    return control["rating"] == "passed"
```

This Python check needs no list of statuses, and it returns false for any new rating. The portal can color tiles by `rating` and display `status` as the explanation.